Backers on a crowdfunding site post in two places. Public comments under a campaign need a quick show-or-hide answer, while direct messages to creators go into a queue that staff want ordered by seriousness. The developer assumes that this calls for two unrelated systems.

Claude can return either kind of verdict, depending on what the prompt requests. Anthropic's Python moderation examples have one function for each. `moderate_message` asks for a Boolean `"violation"` field, which suits the public comments. `assess_risk_level` asks for a numeric `"risk_level"` from 0 (no risk) to 3 (high risk), which suits the queue. Both take the message and the list of unsafe categories, so one list can feed both paths.

```python
violation, violated_categories, explanation = moderate_message(
    comment, unsafe_categories
)
risk_level, violated_categories, explanation = assess_risk_level(
    comment, unsafe_categories
)
```